Local sessions, in the Compliance API, are sessions such as Cowork and Claude Code that users run on their own machines or in Claude add-ins while signed in with a Claude Enterprise account. Capture happens only as a session's requests reach the Claude API. A local session transcript therefore shows what Claude was asked to do and what it returned. Activity on the device that never travels to the API does not appear in it.